**`Session not found` is the go-ahead for removing a leftover volume**

A reply of `404 Not Found` with `Session not found` confirms that a self-hosted Claude Managed Agents session is deleted, while output that shows the session means that it still exists and its volume must be left alone. Get the reply with the port forwarded and `ANTHROPIC_API_KEY` set:

```bash
ant --base-url http://127.0.0.1:8400 beta:sessions retrieve --session-id <session-id>
```

After the 404, remove the object that owns the volume. The files disappear with it, except under a `Retain` reclaim policy. Clusters other than GKE name the resource `sandboxclaims`, and on GKE the command is:

```bash
kubectl -n cma delete sandboxes -l anthropic.com/session-id=<session-id>
```